**Worked Example: A New Developer Joins Cloud Accounting Plus at Money Forward**

Cloud Accounting Plus is one of the fastest-growing products at Money Forward, a Japanese financial software company. Its development team grew from Tokyo and Kansai to include teams in India and Vietnam. Consider a developer joining one of those teams, using the setup described in Anthropic's Claude Code case study.

1. **Keep the preferred editor.** Claude Code is built as a command-line interface (CLI), which proved essential given Money Forward's varied IDE ecosystem. The developer can work with WebStorm, JetBrains IDEs, RubyMine or VS Code without switching tools.

2. **Run the onboarding command.** Money Forward built an automated onboarding system on Claude Code that starts with one command:

```
/onboarding
```

3. **Follow the interactive guidance.** The system walks the new member through the process and handles frontend, backend and end-to-end repository setup.

4. **Move on to regular work.** Beyond onboarding, Money Forward engineers use Claude Code for full feature implementations, large-scale refactoring and pull request review automation.

Staff Engineer Aaron Li credited the change to Claude Code's agentic capability. "What used to take a week now takes a day," Li said, noting that existing team members have saved countless hours they once spent helping newcomers get their environments running.

Further support for distributed teams was still a plan at the time of the case study. Money Forward said it intended to extend Claude Code across the full software development lifecycle, including multilingual code explanations for teams in Japan, India and Vietnam, along with product discovery, test generation and SRE operations.